Lucía installed her own Claude Code plugin and then opened a project where she had never set it up. Her hook script tried to read a settings file that wasn't there and threw an error. The fix is the quick exit pattern described in the plugin-settings reference of the plugin-dev toolkit, which both multi-agent-swarm and ralph-loop follow. A hook that reads a `.claude/plugin-name.local.md` file checks before anything else whether the file exists:

```bash
if [[ ! -f "$STATE_FILE" ]]; then
  exit 0  # Not active
fi
```

With no file present, the script leaves at once with status 0. The reference gives two reasons for putting this check first: it avoids errors when the plugin isn't configured, and it keeps the hook fast.